Being assigned to a usage tier automatically is not the only thing that shapes an organization's Claude API limits. A team expecting more usage than its current limits allow can first view its rate limits and spend limits in the Claude Console, then ask for an increase. The Claude Platform documentation calls this option "Requesting higher limits."